**Q: I teach grade 4, and my understanding is that a conceptual check from the `k12-check-for-understanding` skill always involves some visual model. Do I have that right?**

Yes, for your grade. Anthropic's skill requires that a conceptual check in K–8 have at least one item that includes or describes a diagram, number line, area model or tape diagram. Its reasoning is that an all-symbolic conceptual item measures procedure instead. Procedural checks have a different requirement: at least one item must show work as a student would, through a partially worked problem, a worked example with an error to find, or a show-your-work prompt. One more rule applies to the choice of form. If the confirmed component that the check focuses on names a representational form, Claude is told to use that one.